**Moda: a design canvas for Claude**

"Moda - Slides and Designs" is a plugin in the Claude marketplace, found at claude.com/marketplace/plugins/moda. Its tagline reads "Fully editable PowerPoints, Meta ads, motion graphics & social," and the word *editable* is the idea around which the rest of the listing is built.

According to that listing, Moda gives Claude a real design canvas, meaning a workspace for presentations, sales collateral, and marketing assets. Moda contrasts this with two other kinds of output, flat images and HTML. Work made in Moda is described as polished and on-brand, with text and layers that remain fully editable.

Editability shapes how revisions happen. A user has two routes: change any element directly, or ask Claude to revise the whole design. Moda's listing compares the experience to Figma or Canva, saying that every layer stays under the user's control, and it adds that no design skills are needed.

Slide decks show how the work leaves Moda. Presentations created with the plugin export natively to either PowerPoint or Google Slides.

The listing also addresses groups of users. Moda claims there that it is trusted by thousands of teams, ranging from small businesses to large enterprises. For organizing shared work, it names three features: team templates, sharing and permissions, and realtime collaboration.